Aiko, a frontend contractor, spent several prompts in Claude Code discussing how a checkout form should validate addresses. The discussion was useful, but the edits Claude made along the way were wrong. She wants the files back and would hate to lose the chat.

The rewind menu in Claude Code handles this. It opens with a double tap of Escape on an empty prompt and reverts to a checkpoint, which every user prompt creates. The menu has three restore options:

- **Restore code and conversation** rolls back both together.
- **Restore conversation** rolls back just the chat.
- **Restore code** rolls back just the files.

Aiko chooses "Restore code." Had the edits been fine and the chat the problem, "Restore conversation" would fit. When both have gone wrong, "Restore code and conversation" is the option.